# Q&A: Changing and tuning the employment-legal plugin after setup

These questions concern the `cold-start-interview` skill of the employment-legal plugin, which is part of Anthropic's claude-for-legal GitHub repository. The skill runs the plugin's setup interview and writes a practice profile: a configuration recording where the company has employees and how its employment team escalates issues.

---

**Q: I just got through setup for the employment-legal plugin. Where did my answers go, and am I stuck with them now?**

You aren't stuck with any of them. The `cold-start-interview` skill, which runs setup for the employment-legal plugin in Anthropic's claude-for-legal repository, instructs Claude to finish by telling you where the configuration was written:

```
~/.claude/plugins/config/claude-for-legal/employment-legal/CLAUDE.md
```

Claude is told to describe that file as "a plain text file you can read and edit directly" and to add that "Anything you answered can be changed." You can open it in a text editor, look over what was recorded about your states, review triggers and escalation rules, and revise an answer that no longer fits.

---

**Q: Options for changing employment-legal config post-setup?**

The closing message of the employment-legal plugin's `cold-start-interview` skill lists three routes, each suited to a different size of change.

For a quick change, edit the config file at `~/.claude/plugins/config/claude-for-legal/employment-legal/CLAUDE.md` yourself.

For a full re-interview, run:

```
/employment-legal:cold-start-interview --redo
```

To re-check what is connected, run:

```
/employment-legal:cold-start-interview --check-integrations
```

The last command skips the interview altogether. It repeats only the check of connected integrations and rewrites the `## Available integrations` table in the config file, so it fits the case where your connectors have changed but your answers haven't.

---

**Q: My understanding is that `--redo` on the employment-legal cold-start interview is all or nothing, so fixing one topic means sitting through the whole thing again. Is that right?**

That's mistaken. Run without an argument, `--redo` does repeat the full setup interview, but the employment-legal plugin's `cold-start-interview` skill also lets you name a single part of the practice profile:

```
/employment-legal:cold-start-interview --redo <section>
```

Replace `<section>` with the part you want to revisit, and Claude re-interviews you on that part only instead of starting over. The skill's closing note mentions this form next to another option, editing the config file directly, so a change to one area of the employment-legal profile can be made either way.

---

**Q: I've practiced employment law in-house for years, but this plugin is new to me. Once it's configured, which settings do people usually end up coming back to?**

The employment-legal plugin's `cold-start-interview` skill names three that people adjust most, each with its own reason for changing.

The **jurisdiction list** changes as the company's footprint grows, meaning the set of states and countries where it has employees. The **high-risk termination flags** get tuned as users work out, in the skill's words, "what's actually scary vs. what's noise." The **escalation matrix** is revised as reporting lines shift.

That ranking is the skill's own statement, which Claude is instructed to pass along when setup ends. All three settings are kept in the plugin's configuration file and can be edited there.

---

**Q: If a termination review from the employment-legal plugin reads wrong to me, I'm guessing that's usually something in my profile to adjust, not a reason to give up on the tool. Have I got that right?**

Yes, that matches what the plugin says. Its `cold-start-interview` skill tells Claude to end setup with a note headed "Your practice profile learns," which explains that the profile "gets better as you use the plugins." The note states: "When a skill's output feels off, that's usually a position to tune. The output will tell you which one."

A position here is a stance recorded in your practice profile. According to the note, an employment-legal result that seems off usually traces to one of those recorded stances, and the skill's output identifies which one to change.

---

**Q: Honestly, I'm an HR person and I'd rather not poke around in config files or memorize flags. Can I just tell it what I want changed?**

You can. The closing note of the employment-legal plugin's `cold-start-interview` skill says you can always ask for a change in ordinary language, and it gives two sample phrasings: "update my playbook to prefer X" and "change my escalation threshold to Y." Swap in your own preference or threshold for X or Y. According to the note, the relevant skill then writes the change to your practice profile, so you don't have to open the file.

Editing the config file and running `/employment-legal:cold-start-interview --redo <section>` remain available, but for the employment-legal plugin a plain-language request is a supported way to update the profile.

---

**Q: So the employment-legal profile is supposed to be usable straight after a short setup, and it only gets really tailored with regular use. Correct?**

That is the claim the plugin makes. The closing note of the employment-legal plugin's `cold-start-interview` skill ends with these two sentences: "Ten minutes of setup gets you a working profile. A month of use gets you one that reads like you wrote it yourself."

The first figure describes what the setup interview delivers, a practice profile that functions. The second describes what the note expects after about a month of using the plugins and tuning positions along the way. Both are the skill's own statement, which Claude is told to give the user when setup finishes.